**Q: Which Claude models does Reversia run, and what does each one do?**

At the time of Anthropic's case study on Reversia, the Shopify store translation platform used two models in separate roles. Claude Sonnet 4.6 was the primary translation model. Claude Haiku 4.5 ran a secondary quality-check pass on all translated content, and its job was to flag inconsistencies before publication. In that arrangement one model produced the translation and a different model checked it before shoppers could see it. The case study also records an intended change: the Reversia team planned to upgrade to Opus 4.7.